**I have an error string from our MCP tunnel. Which list covers it?**

*I figured there'd be a single table of errors for Claude Enterprise tunnels, but I can't match my message.*

The messages are split into four groups: errors in claude.ai, setup errors, tunnel client errors and proxy errors. Let the place where you found the message choose the group.

- Output of `kubectl -n mcp-tunnel logs job/mcp-tunnel-setup`, the Helm setup Job, belongs to the setup errors.
- A message in the tunnel client's log, or in the output of its `doctor` diagnostic, belongs to the tunnel client errors.
- An error in the proxy's logs, which you read after `doctor` fails the `local proxy` check, belongs to the proxy errors.